**Giving a Claude Enterprise role a default for current and future connectors**

A custom role on a Claude Enterprise plan doesn't need its connectors configured one at a time. One setting establishes a permission level for all of them, including connectors that haven't been added yet, and exceptions are then made per connector. For example, an admin can make "Needs approval" the role's default and raise a single connector to "Always allow." The setting that does this is the All connectors row, which sits first on the role's Connectors tab under Organization settings > Roles.